**Removing Claude Code session data ahead of automatic cleanup**

When a developer's local session data has to go before Claude Code's retention sweep would delete it, one command clears most, though not all, of it. Project entries in `~/.claude.json` and prompt history in `~/.claude/history.jsonl` are erased. So are entries under `~/.claude/` in `file-history/`, `debug/`, and `tasks/`, plus the auto memory and transcripts kept in `~/.claude/projects/`. That command is `claude purge`, available from Claude Code v2.1.288.